**Q: How picky is Claude Code when comparing MCP server URLs for duplicates? My entry has `https://example.com/mcp` and a plugin has `https://EXAMPLE.com:443/mcp/`.**

Those two count as one endpoint. Claude Code matches plugin-provided MCP (Model Context Protocol) servers and claude.ai connectors by endpoint, and it overlooks three differences in spelling: upper or lower case in the scheme or host, the scheme's default port (`:443` for `https`, for instance), and a trailing slash. Your URLs vary only in those ways. Other differences produce two separate servers: a different path, query string, userinfo or non-default port. So `https://example.com:8443/mcp` would not be a duplicate of your entry.